# Design note: a release history view for Claude plugins

This note maps a plugin release timeline onto activity types from the Compliance API endpoint `GET /v1/compliance/activities`. Each row of the timeline comes from a type passed in `activity_types[]`.

**Authoring.** The plugin as a whole generates `claude_plugin_created`, `claude_plugin_updated`, `claude_plugin_replaced` and `claude_plugin_deleted`. A new version generates `claude_plugin_version_created`. Keep `claude_plugin_enabled` and `claude_plugin_disabled` out of this lane, because they describe one user toggling the plugin for their own account.

**Scanning.** A security scan that finishes with a verdict is `claude_plugin_security_scan_completed`. An administrator can allow a version in spite of its verdict, and `claude_plugin_security_scan_override_updated` marks that decision. The same type marks the allowance being revoked, so the view must not label every such entry as an approval.

**Site access.** When a version brings new sites and an admin accepts them for the organization, Claude can reach those sites. The record is `claude_plugin_listed_web_request_sites_accepted`.

**Serving.** Creating a version and serving it are separate types. `claude_plugin_served_version_updated` has three origins:

- an administrator or the plugin's owner selected a version;
- a version that was saved or synchronized became the served version;
- an accepted library submission was published into the plugin.

**Archive access.** A member-owned plugin has version archives that hold that member's own files. Downloading one is logged as `claude_plugin_archive_accessed`, which the timeline shows on a row of its own.